**Requirements of the GEO/SRA data acquisition workflow**

The GEO/SRA data acquisition workflow in the bio-research plugin's nextflow-development skill downloads raw sequencing data and prepares it for nf-core pipelines. It requires Python 3.8+ and network access to NCBI and ENA. Two Python libraries are optional: `requests`, which is recommended, and `pyyaml`, which is used for genome config. A single command installs both:

```bash
pip install requests pyyaml
```